A freelance developer, Tomasz, has written several Python functions for a bike shop's support queue and wants Claude to call them in sequence. He was about to write his own loop to pass results back and forth.

The Anthropic Python SDK has a beta tool runner for this job. He decorates each function with `@beta_tool`, which passes its arguments and docstring to Claude as tool metadata, and then hands the list of functions to `client.beta.messages.tool_runner`. The Claude Cookbook compaction tutorial of November 24, 2025 creates its runner this way, using SDK 0.74.1 or later:

```python
import anthropic
from anthropic import beta_tool

@beta_tool
def get_next_ticket() -> dict:
    """Retrieve the next unprocessed support ticket from the queue."""
    ...

client = anthropic.Anthropic()
MODEL = "claude-sonnet-4-6"
tools = [get_next_ticket]
messages = [{"role": "user", "content": "Begin by fetching the first ticket."}]

runner = client.beta.messages.tool_runner(
    model=MODEL,
    max_tokens=4096,
    tools=tools,
    messages=messages,
)
```

No `compaction_control` parameter appears here, so the conversation history is never summarized and every tool result stays in it.